**Can the `legal-hold` skill email the notice to custodians for me?**

No. In the litigation-legal plugin of Anthropic's claude-for-legal GitHub repository, the `legal-hold` skill drafts the hold notice as a .docx file and stops there. The user sends it by email according to house convention. On first issuance the draft is named `legal-hold-v1.docx`.

Direct sending is mentioned only as a possible future integration: a Gmail/O365 MCP integration could send the notice directly after user review. That is not something the skill does now, and even the future version is described as sending only once the user has reviewed the notice.